Beekeepers in a regional club have long sent PDF inspection logs to Claude through a Rust app. Now they want to add hive photos. The developer uploads a photo, gets an ID back, and is about to paste in the same line that the PDFs use.

Images need a different constructor. With the Files API in the Anthropic Rust SDK, a message points to an uploaded file through a content block built from the file's ID. `DocumentBlockParam::from_file_id` builds the block for documents such as PDFs, while `ImageBlockParam::from_file_id` builds the block for an image:

```rust
let question = MessageParam::user([
    ImageBlockParam::from_file_id(&file.id).into(),
    ContentBlockParam::text("Describe what you see on this frame."),
]);
```

The app keeps the document constructor for the logs and switches to the image constructor whenever the uploaded file is a photo.